**Decision guide: new contract, version increment, or neither?**

Skills in the Claude for Manufacturing plugin exchange data through handoff contracts, each defining a shape that one skill emits and another reads. Every contract carries a `contract_version` integer. When something about a handoff changes, the plugin's contract rules determine the response.

**A skill's structured output is about to become another skill's declared input.** This calls for a new contract, written ahead of both the producing side and the consuming side. Each field gets a type, a source and a missing behavior. A worked example goes in as well, because the example is what makes a shape mismatch obvious to someone reading the contract, and a table of fields alone does not do that.

**The shape of an existing contract changes.** Increment `contract_version`.

**Only the values change.** Leave `contract_version` as it is, since the integer tracks shape and not content.

**A consumer is reading an older version.** It reads the fields it knows and treats the rest as absent. What happens next depends on each field's declared missing behavior, of which three are permitted:

- *Required:* the consumer blocks and says which field is missing and which skill should supply it.
- *Degrades:* the consumer proceeds and states the limit in its output, in words.
- *Optional:* the field is additive, and its absence needs no comment.

Guessing and defaulting silently are not permitted behaviors, so an absent field is never read as a zero, an empty list or a clean result.